**Q: What knobs does the Claude Agent SDK give me to stop subagents from multiplying, and can I trust them on the SDK version I pinned a while ago?**

There are three limits. Nesting depth (`CLAUDE_CODE_MAX_SUBAGENT_SPAWN_DEPTH`) and concurrency (`CLAUDE_CODE_MAX_CONCURRENT_SUBAGENTS`) are environment variables that you pass through the `env` option. Total spend is a query option: `maxBudgetUsd` in TypeScript, `max_budget_usd` in Python.

Check your pinned version first. The limits behave as described in TypeScript SDK v0.3.219 and Python SDK v0.2.127 and later, which are the releases bundling Claude Code v2.1.219 or later. Earlier releases lack some of these limits or use different defaults, so upgrade before you count on them to bound a run.